**Archiving a workspace doesn't free its encryption key for deletion**

A team might archive a workspace and expect Terraform to delete that workspace's key configuration next. The deletion isn't available, because it requires that no workspace, whether archived or active, uses the key, and attachment goes in one direction only. What remains possible with the Anthropic Terraform provider is to end management of the key through a `removed` block with `lifecycle { destroy = false }`. These rules apply to the `anthropic_external_key` resource.